To see how a budget is performing, how spending trends run across periods, or which expenses recur, a PocketSmith user can ask Claude in plain language. The same route gives access to monthly reviews and financial health snapshots. These budgeting functions belong to the Claude marketplace connector that gives Claude full access to PocketSmith data, PocketSmith Complete Access.